To test new prompts, a team behind a plant-care chatbot copies saved conversations from production and resumes them in a staging setup. Staging uses a separate, unlinked Claude Platform account. The saved history includes the model's reasoning from each turn, and the bot is moving from Claude Haiku 4.5 to Claude Haiku 5.5.

This workflow meets a restriction. Thinking blocks from Claude Haiku 5.5, the `thinking` content blocks in its responses, work only in the account that produced them or in an account linked to it. Blocks created in production won't work in the unlinked staging account.

The team should replay each stored conversation through the account that produced it, which is easier if the originating account is recorded with every conversation. The restriction matters only to apps that store conversations and replay them through a different account.